For Claude to work with a team's tools in Slack, access to those tools has to be granted to the channel or workspace. Claude Tag groups that access (connectors, repositories, plugins, credentials, domains and the like) under one name, optionally with instructions for Claude, and the whole group is attached to the Slack channel or workspace. This named group is called a Bundle. Claude Enterprise organizations can manage it with the Claude Tag API, which is in beta.